# How to set up approvals for an agent that issues payouts

These steps apply to Claude Managed Agents (beta) when an agent has a custom tool that sends payouts, along with `bash` and `web_fetch`. A custom tool is executed by your application, and each tool's `permission_policy` sets how the server handles its calls.

1. **Put the payout tool on `always_ask`.** Every tool able to move money, whether by payment, withdrawal, transfer or payout, needs a person's approval on each call. That rules out `always_allow` and `auto`.

2. **Gate execution in your own code.** Do not run a payout call until a person has approved it.

3. **Know what `auto` offers the other tools.** The server may allow, deny or pause each call, which fits long runs with too many calls for manual approval. It is not a human checkpoint, so any tool that requires review before running belongs on `always_ask`.

4. **Add the controls that accompany `auto`.** Use limited networking, a narrowly permissioned key, a budget and an idle-session alert.

5. **Limit the network separately from the web tools.** An `allowed_domains` list on `web_fetch` governs that tool and leaves `bash` unaffected. Set the environment's `networking.type` to `limited` and list only the needed hosts in `allowed_hosts`.

6. **Show paused calls to a reviewer.** Review each one before allowing it. If the client approves them all with no person looking, the outcome equals `always_allow`.

7. **Plan for hours when no reviewer is present.** A paused session keeps waiting with no time limit, so an unattended session needs a client that responds to paused calls or interrupts the session. In a session with async tools, the agent's other work continues while one call awaits approval.